`eligibility_list_id` names the version of Anthropic's eligibility list that your customer matched. It goes in the `list` value of the `efs_edc_20261119` key in `policy_attestations` when `POST /v1/user_profiles/{id}` (beta `platform-efs-attestation-2026-11-05`) marks the customer as eligible for zero data retention (ZDR). Other keys in `policy_attestations` stay unchanged. An unpublished or retired version ID returns `400`.

```json
{
  "policy_attestations": {
    "efs_edc_20261119": {
      "type": "list",
      "eligibility_list_id": "elst_011CZkZEw1jJdr7oATSiWoB2"
    }
  }
}
```